**A top-to-bottom tour of the tres-recon-gaps dashboard**

The HTML page built by the tres-recon-gaps skill of the TRES Finance plugin for Claude Code has a fixed arrangement. At the top is a sticky header with the logo and a refresh timestamp, which records the time the page was loaded. Below it come the page title row and then 5 summary cards, each showing a metric.

Next is the toolbar, made up of a search input, 3 selects and an item count pill. Users can filter by text, by direction (All/Positive/Negative) and by platform, and the platform choices fill in automatically. Whichever filter changes, the pill's "X items" figure follows in real time.

The body of the page is a series of collapsible asset groups, all open by default. Clicking any part of a group's header toggles it. The header holds a 36×36px avatar with a purple tint and 2-letter initials taken from the asset symbol, the name, the platforms list, the number of rows and the net fiat gap, colored blue or red by sign.

Inside each group is a table of 8 columns, in this order: Wallet, Platform, Fiat gap (USD), Token gap, On-chain bal., Calculated bal., Pending txs and Actions. Its minimum width is 900px, so narrow viewports scroll horizontally.

Three further elements complete the page: a plug modal overlay, an auto-fill modal overlay and a toast, which is a notification at the bottom right. An open modal closes with the ESC key or with a click on the overlay outside it.